**The `types[]` filter on List Events**

`types[]` is an optional query parameter of the Claude API's beta List Events endpoint for Managed Agents sessions. It takes an array of `BetaManagedAgentsSessionEventType` values and filters the results by event type. The values are the same strings that appear in the `type` field of returned events, for example `user.message` or `agent.tool_use`. If `types[]` is omitted, all event types are returned.

```
GET /v1/sessions/{session_id}/events?types[]=agent.tool_use
```